# Code review: a script that wraps a Claude Code `-p` run

The script under review runs Claude Code non-interactively and saves what it prints:

```bash
claude -p "Update the changelog" > out.txt
```

**Comment 1: the file may end in an error notice.** If the stream fails partway, default text output prints the last text block that Claude Code still holds from earlier in the turn, followed by a message ending in `The response above may be incomplete.` The file can also contain that message alone, for example after Claude Code compacted the conversation mid-turn and cleared the text. Versions before v2.1.219 printed only the message and dropped the response already produced. With `--output-format json` or `stream-json`, the message is reported in the `result` field, which gives the script one place to look:

```bash
claude -p "Update the changelog" --output-format json > out.json
if jq -r '.result' out.json | grep -q "The response above may be incomplete"; then
  echo "Turn was cut off" >&2
fi
```

**Comment 2: add a recovery step.** To finish a cut-off turn, resume the session once the connection is stable and send `continue`, the same reply you would type in an interactive session.

**Comment 3: nobody answers permission prompts here.** Suppose the run uses auto mode, where a classifier model decides on actions. A long conversation that Claude Code can't compact on its own may exceed the context window of the classifier request. This run has no permission host to answer prompts, so the action doesn't run unless a PermissionRequest hook allows it. For an action from a background subagent, the error result can contain `Agent aborted: auto mode classifier transcript exceeded context window in headless mode`; neither the subagent nor the run stops.